Archive Federation Issuer, the Claude API endpoint `POST /v1/organizations/federation_issuers/{federation_issuer_id}/archive`, requires an OAuth access token that has the `org:admin` scope. There are two ways to get such a token: run the command below, or obtain it through a workload identity federation rule.

```bash
ant auth login --scope org:admin
```

An Admin API key does not work for this endpoint.